Rate Limits API requests on Claude Platform can be authenticated with any of three Admin API credentials:

- a Console Admin API key;
- an access token with the `org:admin` scope;
- a personal or service account key scoped to the organization.

The third kind has the permissions of the user or service account that it belongs to. Keys scoped to a single workspace are not accepted, and workspace keys fall in that excluded category.